Syncing state across Zoom breakout rooms is work for the app's own backend, according to the breakout room guide in the Zoom plugin for Claude. The guide's example has the frontend report in whenever a room is entered, sending the current room's `meetingUUID` under the key `roomUUID` and the original meeting's UUID under `parentUUID`. The function that does this is `registerRoom()`, and its POST request goes to `/api/room/register`.

```javascript
await fetch('/api/room/register', {
  method: 'POST',
  headers: { 'Content-Type': 'application/json' },
  body: JSON.stringify({
    roomUUID: meetingUUID,
    parentUUID: context.parentUUID || meetingUUID,
  })
});
```